Moving a Claude Code session that is already underway into the Claude Code Desktop app takes one command. The same session carries on in the app, provided your platform and sign-in are supported and you meet the minimum versions that apply to them. Type `/app` or the command's main name, `/desktop`, at the start of a message to make the move.